**Parent-organization key and single-organization key: how each appears in the activity record**

Either of two kinds of Compliance Access Key can read Security posture results from the Claude Compliance API at `GET /v1/compliance/organizations/{organization_id}/security_posture`. They differ in reach and in one field of the activity that a read records.

| | Key for the parent organization | Key for a single organization on Claude Enterprise |
| --- | --- | --- |
| Organizations it can name | Any linked organization | Only its own |
| Records `compliance_api_accessed` | Yes, one per qualifying request | Yes, one per qualifying request |
| `url` of the activity | Names the organization read | Names the organization read |

The remaining field is `organization_uuid`, which is `null` when the request used a key for the parent organization. Grouping activities by that field would put every parent-key read into one unlabeled pile. The `url` is the dependable place to learn which organization was read, whichever key made the call.

A qualifying request is one that gets through the key, scope, and version checks and has no query parameter. Success is not a condition. Suppose a well-formed request returns a 503 `overloaded_error` with the error code `posture_evaluation_failed`, meaning the result could not be produced. That request still records its activity, and a retry that qualifies records another.

This request qualifies when its key covers the organization and holds `read:compliance_org_data` or `read:org_audit`:

```bash
curl --fail-with-body -sS \
  "https://api.anthropic.com/v1/compliance/organizations/91012d09-e48b-438e-a489-1bebfd8fa6f9/security_posture" \
  -H "x-api-key: $ANTHROPIC_COMPLIANCE_ACCESS_KEY" \
  -H "anthropic-version: 2026-10-21"
```

Appending any query parameter turns it into a 400, and it no longer qualifies.